Adaptive thinking, enabled on the Claude API with `thinking: {type: "adaptive"}`, affects more than the start of a response. In an agent loop, where Claude calls a tool, receives the result and may then call another, adaptive thinking makes Claude interleave thinking between those tool calls. The interleaving is automatic and comes with the adaptive setting.